# A pre-warmed cache entry might be gone before the next batched request

An ephemeral prompt cache entry is useful only if the follow-up Claude request arrives while the entry still exists. When the entry is written during batch processing, it would likely have expired by then. For that reason cache pre-warming, done by setting `max_tokens: 0`, is excluded from the Message Batches API, where the lowest accepted `max_tokens` is `1`.